**I've used pytest for years, so I assume I can run one end-to-end test in the Claude Agent SDK for Python by file path and test name instead of the whole suite. Correct?**

Correct. Give pytest the file path and the test name joined by `::`. The README in the repository's `e2e-tests/` directory lists three ways to run these tests: everything in the directory, only the tests carrying the e2e marker (by adding `-m e2e`), or one specific test.

```bash
# All end-to-end tests
python -m pytest e2e-tests/ -v

# Only tests with the e2e marker
python -m pytest e2e-tests/ -v -m e2e

# One test
python -m pytest e2e-tests/test_mcp_calculator.py::test_basic_addition -v
```

Set `ANTHROPIC_API_KEY` first, since these tests fail without it.